**Pasted the reconnect-and-tail loop for Claude Managed Agents into my Java class and `JsonValue` won't resolve. What imports am I missing?**

`JsonValue` lives in the Anthropic Java SDK's `com.anthropic.core` package. The pattern uses four imports in total:

```java
import com.anthropic.core.JsonValue;
import java.util.HashSet;
import java.util.Map;
import java.util.Optional;
```

`HashSet` backs the set of event ids you have already seen. The other three form the type of the raw event JSON from which the id is read:

```java
var seenEventIds = new HashSet<String>();
Optional<Map<String, JsonValue>> obj = event._json().orElseThrow().asObject();
seenEventIds.add(obj.orElseThrow().get("id").asStringOrThrow());
```

In that snippet, `event` is a session event from the beta `client.beta().sessions().events()` calls, either listed or streamed. Iterating the stream directly with a `for` loop also needs Java SDK 3.3.0 or later.